A conversation's opening message belongs to the history that Claude's preserved-thinking prefix check compares against each replayed thinking block, so a running conversation resends it exactly as last sent. One deliberate exception exists: moving a file or stored memory out of that message, or out of `system`. That move is an edit and invalidates all of the conversation's earlier thinking; on 2026-12-16 it was observed to return a 400 on the Claude API in `"error"` mode. A harness that makes the move deletes all earlier `thinking` and `redacted_thinking` blocks once, between tool rounds, and records the deletion.